**Q: Insider trading policy questions in the corporate-legal cold-start interview: what are they?**

There are three, asked in the Public Company module of the cold-start-interview skill, the setup interview for the corporate-legal plugin in Anthropic's claude-for-legal repository. The first is when your trading windows are open relative to earnings. The second is who falls under pre-clearance requirements: all officers and directors, or a broader list. The third is what process applies if a blackout exception is ever needed. These questions come up only when the Public Company module is active, and the answers go into the `## Public Company` section of the plugin config.